`CallToolRequestParams` is the rmcp type that describes a tool call from a Rust Model Context Protocol (MCP) client. Its `new` constructor takes the tool name. The `with_arguments` method attaches arguments, and the tutorial client (2026-07-28) uses it only when the input value is a JSON object. The finished params are passed to the session's `call_tool` method, which is awaited.

```rust
let mut params = CallToolRequestParams::new(name.to_string());
if let Some(arguments) = input.as_object().cloned() {
    params = params.with_arguments(arguments);
}
let result = session.call_tool(params).await;
```